**I found the matters folder in Anthropic's litigation-legal plugin, but where do letters we send, papers we receive and our outside counsel emails end up?**

Three other folders sit beside `matters/` in the Litigation Counsel Plugin. Outbound demands go in `demand-letters/[slug]/`, which holds `intake.md`, `draft-v1.docx` and `checklist.md`. Incoming demands, subpoenas and regulator letters go in `inbound/[slug]/`, which holds the incoming file as `incoming.[ext]`, a `triage.md`, and `response-v1.docx` if you respond. Weekly status-request drafts for outside counsel (OC) go in a dated folder, `oc-status/[YYYY-MM-DD]/`, containing `_summary.md` and one email per matter saved as `[slug].md`.